An insurance-claims tool appends dozens of damage photos, each with a caption, in one turn. The developer marks only the final block for caching, and the request fails to reuse the conversation cached before the upload.

Claude prompt caching searches backward at most 20 positions from each breakpoint, the `cache_control` marker on a block. A turn that adds more than 20 positions, such as many text and image blocks or a long sequential tool loop, can leave the earlier entry out of reach. The miss raises no error.

The Claude API allows two remedies. One is an intermediate breakpoint about every 15 positions within a long turn. The other is to mark a block that lies within 20 positions of the previous turn's last cached block. A marked caption looks like this:

```json
{"type": "text", "text": "Photo of rear bumper", "cache_control": {"type": "ephemeral"}}
```